**Decision Guide: Retry, Accept, or Export Earlier?**

When a Compliance API request for session or chat content comes back without it, one of three responses fits.

**Retry when the encryption key is the obstacle.** Organizations with customer-managed encryption keys receive local session transcripts (sessions run on users' machines) in the usual way. During a period when the key cannot be used, the messages endpoint answers with 503 Service Unavailable instead of the transcript, while session metadata continues to be listed. The thing to fix is the key's usability.

**Accept the gap when the session was outside coverage.** A data-handling setting can be the reason. Sessions under zero data retention are excluded. With HIPAA readiness enabled, an organization's local session data is limited to Cowork and Claude Code and is stored for 30 days. The way Claude Code was run can also be the reason:

| Claude Code session | Captured? |
| --- | --- |
| Authenticated with a Claude Console Developer API key | No |
| Run through Amazon Bedrock, Google Cloud, or Microsoft Foundry | No |
| Cloud session, including a cloud scheduled task (formerly a routine) | Only if it belongs to a project in the new projects experience (coverage in beta) |

**Export earlier when the content was deleted.** The Compliance API cannot bring back content hard-deleted through the API itself, chat content that a user deleted in claude.ai, remote sessions that were deleted, or content that the retention policy removed. No later request restores these, so whatever must be kept has to be exported before the deletion happens.